Samuel answers support calls at a hospital supplier, where staff read their Claude errors aloud over the phone. He wants to tell from the first few words what the server returned.

In Claude for Outlook, on Foundry direct or an LLM gateway using `gateway_api_format: anthropic`, the chat pane's wording follows the HTTP status when the gateway or Microsoft Foundry resource refuses the model ID that Outlook sent.

| Status | Error in the chat pane |
| - | - |
| 400 | Starts with "Something went wrong with your request." |
| 403 | Starts with "Access denied." On a gateway, the gateway's own message can follow. |
| 404 | Names the model and says it "isn't available in your organization's Claude setup. Ask your administrator to enable it." |

A 401 has its own wording, and other statuses and some gateway messages show other errors. The `status` line from Copy error details gives Samuel the exact number.